The Send Raw Video example, part of the Zoom plugin in Anthropic's knowledge-work-plugins repository, covers injecting custom video frames into a Zoom Video SDK session on Windows. It lists four use cases for the technique: a virtual camera with custom content, video filters or effects, playback of pre-recorded video, and computer-generated graphics. In each case the application supplies the frames that other participants see.